A meeting bot can be checked for a stable connection before it begins processing, and a user can be alerted when their connection quality drops. An app can also reduce video resolution automatically under poor quality, log quality metrics to help with troubleshooting, or track meeting quality metrics for analysis. These five purposes, labeled Bot Health Monitoring, User Notifications, Adaptive Quality, Debugging and Analytics, are the use cases given in "Service Quality Monitoring", the Windows Meeting SDK guide in the Zoom plugin for Claude.